Nothing gets edited before a new release passes verification: that rule opens the process of moving a Claude Enterprise MCP tunnel forward. Once verification succeeds, self-built images are rebuilt, the release is prepared, the change is applied, and a tool call confirms that the tunnel works. An organization with two installs of the tunnel stack, the deployed software behind the tunnel, runs the whole sequence twice. This sequence is the upgrade to a new release.